**Case study: preparing seminar notes on a novel with one cached batch**

A teacher has the text of a novel and a list of discussion questions, and needs the answers by the following week. That schedule suits Claude's Message Batches API, where requests are processed asynchronously within at most 24 hours. All questions concern the same large document, which is the situation for prompt caching: the novel goes in a `system` text block tagged `"cache_control": {"type": "ephemeral"}`, and that same `system` value is passed, unchanged, to each request.

In the Anthropic Python SDK the submission mirrors Anthropic's cached-batch example:

```python
shared_system = [
    {"type": "text", "text": "You are a literary analyst."},
    {"type": "text", "text": large_document_text, "cache_control": {"type": "ephemeral"}}
]

batch = client.messages.batches.create(
    requests=[
        Request(
            custom_id=f"analysis-{i}",
            params=MessageCreateParamsNonStreaming(
                model="claude-opus-5-6",
                max_tokens=16000,
                system=shared_system,
                messages=[{"role": "user", "content": question}]
            )
        )
        for i, question in enumerate(questions)
    ]
)
```

Each question becomes a single `Request` to `claude-opus-5-6` with a 16000-token limit, the question as its lone user message, and an ID starting at `analysis-0`.

Once the batch's `processing_status` is `"ended"`, the answers are gathered:

```python
results = {}
for result in client.messages.batches.results(batch.id):
    if result.result.type == "succeeded":
        msg = result.result.message
        results[result.custom_id] = next((b.text for b in msg.content if b.type == "text"), "")
```

The message is accessed only for results of type `"succeeded"`, so a question whose request errored or expired leaves no entry in `results`. For the others, the stored value is the first text block of the reply, or `""` if the reply has no text block. Results stay available for 29 days after the batch is created.